**Four measures of speed for Claude models, and why they disagree**

"Fast" can mean four things for an application built on the Claude API. *Time to first token* (TTFT) is the wait until the first token arrives. *Time to first visible output* is the wait until the user sees something. *Output speed* is the rate at which tokens are written. *Task time* is the number of seconds until the whole job is complete. A change can improve one measure and leave another flat or worse.

Model size usually acts on TTFT and output speed: a smaller Claude model tends to start sooner and write more quickly. Neither advantage guarantees a shorter task. Should the smaller model write several times as many tokens, or need more calls to finish, the gain can disappear. The reverse also occurs, since a more capable model sometimes completes the work in fewer turns. For that reason a latency study draws its candidates from above the current model as well as from below it.

Thinking separates the first two measures. When a model thinks before producing its first output, the visible reply begins later, and this holds even if the model's TTFT is the shorter of the two being compared.

Effort, the setting for how many tokens a model spends, works through yet another route. Lowering it leaves output speed roughly unchanged. Calls end earlier because there is less to write, and some capability is given up in exchange.

These statements describe directions rather than magnitudes. How many seconds any of them is worth depends on the model and the workload, and is settled by timing completed tasks on an eval.